The languages of the Claude Platform code execution tool are Python and Bash. Code written in either one runs inside the tool's sandboxed container, which is an isolated environment. With the tool in use on a Claude API request, a task might involve a Bash command that lists some files and a Python script that analyzes the data in them. Both pieces run in the sandbox, in support of data analysis, file generation, or iteration on a solution.